**Where the PHP SDK's move to API version 2026-10-21 happened**

A PHP project that upgrades from a 0.x release of `anthropics/anthropic-sdk-php` to a 1.x release crosses a breaking change: support for the new API version 2026-10-21. That change landed in version 1.0.0, which shipped on the same date as the API version's name, 2026-10-21. Code that needs to narrow a list of spend limits by workspace with `workspace_id`, or that handles the `usage_tier` scope type in that list, also depends on 1.0.0, since both arrived in it.